When a bug has been confirmed and needs a code fix, when infrastructure is at fault, or when performance has degraded, the ticket belongs with the Engineering team. A feature request backed by significant demand, a design decision or a workflow gap belongs with the Product team. Claude is given these two destinations, among others, in the routing rules of the ticket-triage skill, which ships in Anthropic's customer-support plugin.